**`supportedDialogKinds` in the browser SDK**

`supportedDialogKinds` is a list accepted by `query()` in the browser SDK of the Claude Agent SDK for TypeScript, added in version 0.3.307. The SDK sends it on `initialize`. One condition applies: when the list is not empty, `onUserDialog` is required as well.